**Starting a value creation plan with or without a company name**

A plan for creating value after an acquisition concerns a particular target company, and a user might start one without saying which company that is. Anthropic's anthropics/financial-services repository on GitHub covers that case with the instruction to "ask the user for the target company details." That question is reserved for runs with no name given, since Claude is directed to work with the company name whenever one has been provided. Both branches are written into `commands/value-creation.md`, the file defining the value-creation slash command of the private-equity plugin.